Letting a governed request proceed takes a short reply from your HTTPS service: status 200 and a JSON object with one key, `action`, set to `"allow"`. In Python the body bytes look like this:

```python
verdict = b'{"action": "allow"}'
```

That reply is the allow verdict of Inference hooks (Claude Enterprise organizations only). Sending it unconditionally is enough for a first test, but such an AI security server also says yes to unsigned requests, so it needs signature verification added ahead of enforcement.